**Q: I work at an identity vendor. Two things: can the MCP Authorization Interest Group walk our customers through configuring our product, and may I explain why we can't support part of the spec?**

No to the first, yes to the second. The Authorization Interest Group of the Model Context Protocol (MCP) discusses patterns, and step-by-step setup walk-throughs for an individual identity provider (IdP) product are out of scope. Constraints reported by vendors are treated differently: what an authorization server or IdP can or cannot implement is in scope, because it counts as deployment experience. Identity-provider vendors are among the participants the group particularly seeks. Keep competitively sensitive or non-public business information out of the explanation.